A nonprofit's volunteer developer gave a timetable to one of his mail scripts, yet it never runs on the clock. He also needs a way to halt a timed job over the holidays.

The project is the Claude Agent SDK email-agent demo (anthropics/claude-agent-sdk-demos), whose event-driven TypeScript scripts are called listeners. Its `CronScheduler` class in `ccsdk/cron-scheduler.ts` uses `node-cron` and schedules a listener only if it exists and its `config.event` is `"scheduled_time"`. A mistyped `listenerId` or a different event leaves it unscheduled, so he checks both. On each run the scheduler calls the `ListenersManager`, the class that executes listeners:

```typescript
await manager.checkEvent("scheduled_time", {
  timestamp: new Date(),
  cron: schedule.cron
});
```

For the holidays, `stopJob(listenerId)` stops one scheduled job, and `stopAll()` stops all of them.